When Anthropic needs a customer of Enterprise Frontier Safeguards (beta) to look into certain messages, the exchange happens through files in one bucket, chosen under **Safety Case and Transcript storage** and called the Case bucket. A JSON file arrives there, accompanied by one Transcript per message, provided Anthropic has a copy of that message. After investigating, the customer's team answers by writing a response file back to the bucket, and Anthropic does the closing. This request to investigate is called a Safety Case. Anthropic may write Safety Notices about such cases as well.